**When Claude Code displays the `role 'system'` placement error**

```text
API Error: 400 messages.6: role 'system' must precede an 'assistant' message or end the array; ...
```

On v2.1.280 or later, seeing this error means the system message the API refused isn't one Claude Code can remove. The usual explanation is a proxy or LLM gateway between Claude Code and the API that added a system message of its own. Earlier versions didn't recognize the wording, so they also showed it for system messages Claude Code itself had sent, and every later turn failed identically.